Graham runs a photography business and asks Claude, in the Claude desktop app, to watermark a whole wedding gallery. The tool on his remote MCP server was written to reply only once every photo is done. Small galleries work, and large ones time out.

On the web and desktop, the Claude app allows a call to a remote MCP server four minutes in total. His developer should make the tool return a result before those four minutes are up, even when photos remain. An unfinished answer delivered in time stays within the limit, while progress updates (short status messages sent mid-call) aren't enough to keep the call running in the Claude app.

The early result should say how many photos are left, and the next call should skip those already watermarked. The gallery then gets finished across several shorter calls.